# Design note: the first screen of an MCP App opened from an entry point

**Context.** A global entry point is a mark on a remote connector's tool that lets people launch its MCP App from the Artifacts page in Claude. What they get is a view, meaning one rendered instance of the app's UI. This note covers how to design that view.

**Assume an empty start.** Nobody has typed a request, and there is no earlier conversation to draw on. On the web, each launch from the entry point starts a new conversation. Make all of the tool's inputs optional, and treat arguments of `{}` as a normal case that deserves a useful starting state, such as a home screen.

**Don't over-read arguments that do arrive.** Claude can choose a value for an optional input. A filled-in argument therefore doesn't prove that the user selected it.

**Decide on display mode.** On the web, Claude opens the view full screen when the view supports `fullscreen`. If the app declares `availableDisplayModes`, put `fullscreen` in that list. A view without `fullscreen` appears inside the conversation instead.

**Allow for an approval step.** Claude can ask the user for approval before the view opens, so the view may not be the first thing on screen. Two settings can affect whether the prompt appears: the tool's permission, such as **Needs approval**, and the conversation's permission setting.

**Declare an icon.** Claude can show a declared icon over the open view as well as on the app's Artifacts tile, so pick one that suits both positions.